Gareth, a training coordinator, spent a quarter building course material with Claude: an interactive quiz that went through five revisions and a PowerPoint deck. His company is switching from Claude Enterprise to its own cloud provider, and he wants to know what he must save himself.

The import into Claude Desktop on 3P (Claude Desktop on a third-party provider) brings these items over only partly. The final version of an artifact that Claude created in a conversation arrives as an output file. Earlier versions don't come over, and a size limit applies. The final version of a file written with Claude's file-creation tool also arrives as an output file. Word, Excel, PowerPoint, and PDF files aren't in exports.

Gareth downloads the deck from its conversation, and he exports or downloads the artifacts he needs before the last day of claude.ai access.